**Give me the sequence for turning on end-customer ZDR in an AWS account on Amazon Bedrock. I'm writing a runbook.**

For an account that doesn't have zero data retention (ZDR) yet, the setup begins with five steps, in this order:

1. Request access in AWS.
2. Link the account and accept the terms in the Anthropic Verification Portal.
3. Check which end customers are eligible, mark them, and move everyone else's traffic out of the account.
4. Opt in.
5. Check the models and set the retention mode.

Notice that the cleanup in step 3 comes before the opt-in. After step 5, ask your Anthropic account team to confirm that ZDR is on before you move eligible customers' traffic in or tell them it applies.